Google Cloud workloads that call the Claude API through Workload Identity Federation do not have to write their own code for exchanging identity tokens and refreshing access tokens. The Anthropic SDKs do both once they are given an identity token option, and if that option accepts a provider, it should fetch a fresh token from the metadata server. The option's name depends on the language:

- Python: `identity_token_provider`
- TypeScript: `identityTokenProvider`
- PHP: `identityProvider`
- C#: `IdentityTokenProvider`
- Go: `option.WithFederationTokenProvider()`
- Java: `IdentityTokenConfig`
- Rust: `.identity_token()`